`configs` is the list inside the `agent_toolset_20260401` tool where a Claude Managed Agents (beta) agent switches on individual tools by name. A research agent that needs the web adds one item for `web_fetch` and one for `web_search`, each with `"enabled": True`. The neighboring `default_config` object sets the toolset's default permission policy, here `auto`. As a Python SDK argument to `client.beta.agents.create`:

```python
tools=[{"type": "agent_toolset_20260401",
        "default_config": {"permission_policy": {"type": "auto"}},
        "configs": [{"name": "web_fetch", "enabled": True},
                    {"name": "web_search", "enabled": True}]}]
```